Three things must be in place before a lawyer can compare documents or search firm data through this Claude connector: a Litera Platform account, completed onboarding, and a tenant administrator who has both enabled the connector and granted entitlements. These are the baseline requirements of the Litera connector for Claude, which is offered to people who are already Litera customers.